**Q: I administer the gateway for our Claude Code users. I remember the `desktop:` overlay taking only a short fixed list of keys. Is the Desktop setting I want still off limits?**

That limit was lifted. The gateway's `desktop:` overlay used to accept 11 hand-listed keys. Claude Code 2.1.232 (August 13, 2026) widened it to accept every released Desktop setting.

Be careful with spelling and values, though. The release made the gateway validate the overlay at boot against Desktop's own schema, and an unknown or invalid key fails boot. A mistyped key under `desktop:` stops the gateway from starting, so if boot fails after you edit that overlay, check those keys first.